Call recordings are covered in Claude by the tools `platform_read_call_recording` and `platform_read_call_recording_content`. For call logs and records there are `list_user_call_log` and `platform_read_user_call_record`, and for message records there is `list_message_store_records`. Each of these appears in the tool list of RingCentral Phone, the Claude marketplace plugin with the tagline "Calls, SMS, and voicemail".